An application built on Anthropic's hosted Managed Agents service can be aimed at a server that your team runs, because self-hosted Claude Managed Agents offers the same API. Two connection settings have to be swapped. Requests go to your server's address as the base URL, and they authenticate with a different kind of key. A Claude API key is the hosted service's credential, while the self-hosted server expects its own, which is called the server API key.